Live captions for an esports tournament get one-line color commentary from Claude, and a late line is useless. Coming from Claude Haiku 4.5, the developer tried Claude Sonnet 5.6 at `low` effort, then prompted it to think less. Both were too slow.

This is the case for the last resort: Claude Sonnet 5.5 with thinking off. It should be chosen over Claude Sonnet 5.6 only when neither `low` effort nor prompting for less thinking is fast enough. Thinking can't be disabled on Claude Sonnet 5.6 itself.

Claude Sonnet 5.5 turns thinking off with `"between_tools"` instead of `"disabled"`, as in this Python Messages API call:

```python
client.messages.create(
    model="claude-sonnet-5-5",
    max_tokens=4096,
    thinking={"type": "between_tools"},
    output_config={"effort": "high"},
    messages=[{"role": "user", "content": "..."}],
)
```

A project already on Claude Sonnet 5.5 that reaches the same point stays there with thinking off. Sent to Claude Sonnet 5.6, `"between_tools"` returns a 400 error.